The configuration file of a school-timetable builder has four empty slots, one per cloud, waiting for each provider's spelling of an experimental Claude feature. The developer assumes that every provider labels it differently.

One slot is enough. A Claude beta, an experimental feature offered before it becomes part of the standard API, has the same name on every platform that accepts it. The context editing beta, for instance, is `context-management-2025-06-27` wherever it is accepted.

What does vary is acceptance: not every platform accepts every beta. A beta that works on the Claude API isn't guaranteed to be taken by another platform, so the useful per-cloud setting is whether to send the name at all. Placement can vary as well. Amazon Bedrock's InvokeModel API reads names from the request body's `anthropic_beta` array, while the Claude API uses the `anthropic-beta` header.